Why can Claude still commit to `acme/recipes`? The tooling lead at a cooking-video publisher took that repository out of the shared engineering Bundle's write list, and another attached Bundle grants it read-only.

Write access in Claude Tag comes from any Bundle in play. A Bundle is a set of access attached to a Slack channel or workspace, and a session can write to a repository if any one of its Bundles grants write access, even when another grants only read-only access. That includes Bundles that Claude Tag manages, such as a channel's own Bundle.

Update Bundle Repositories in the Claude Tag API (beta, Claude Enterprise organizations only) changed just the one Bundle. To end write access, the lead has to find each remaining Bundle behind that channel's sessions that grants write access to `acme/recipes` and remove the repository there as well.